Tomasz maintains digital signage for a car dealership. One display, waiting for a salesperson to approve its Zoom sign-in, receives a reply asking it to back off, and he has to decide whether to abort. The reply is `slow_down`, which Zoom's token endpoint can return during polling in the Device Authorization Flow. The device should not stop: it increases its polling interval by 5 seconds and keeps polling.

In the Zoom plugin's OAuth flows guide (anthropics/knowledge-work-plugins), the wait is held in milliseconds in `currentInterval`, so the handler adds 5000 before scheduling the next call to `poll`:

```javascript
if (errorCode === 'slow_down') {
  // Zoom wants us to slow down, increase interval by 5s
  currentInterval += 5000;
  setTimeout(poll, currentInterval);
}
```

A display that had been polling every 5 seconds would then wait 10 seconds between requests.